**Q: When I sort review cases by `created_at` in the beta Compliance API on the Claude platform, that orders them by when the flagged messages were written, correct?**

Not quite. The value `"created_at"` sorts by when Anthropic sent the case. It belongs to `BetaComplianceReviewCaseOrderBy`, the type that names the field a list of review cases is sorted by, and there are two choices:

- `"created_at"` sorts by when Anthropic sent the case.
- `"updated_at"` sorts by when the case last changed.

Both timestamps describe the case itself. Choose `"created_at"` to order cases by when they were sent, and `"updated_at"` to order them by their most recent change.